**Saving a script that coordinates many subagents in Claude Code**

Spawning and coordinating many subagents in Claude Code can be scripted as a dynamic workflow, which the runtime executes. Ask Claude to write the workflow, run `/workflows` in that session, and save it. A saved workflow is started as a `/<name>` command, and loading happens at startup provided workflows are on. A project keeps these scripts as `.js` files in `.claude/workflows/`.